**Bringing a second Claude organization under an approval**

A company applied from one Claude Platform organization and wants another to use the beta Enterprise Frontier Safeguards feature as well. No second application is needed. The other organization has to be attached to the company in the Verification Portal first, and the company can't reverse that attachment on its own. When the prompts leave the organization out without saying why, support is the place to ask. The portal's word for this step is linking.